**Migration checklist: from a chat-style client to outcomes**

A team has a Claude Managed Agents (beta) client that opens a session, sends `user.message` and reads events until the session goes idle. One job, a weekly sales dataset, is moving to an outcome, in which a grader scores the deliverable against a rubric and the agent revises. This list separates what changes from what stays.

**Stays: the create parameters.** `sessions.create()` gains no `outcome`, `rubric` or `description` argument. Those do not belong there.

**Changes: the kickoff.** The task travels as a `user.define_outcome` event, sent after creation or placed in the session's `initial_events` array. It takes the place of the opening `user.message`, since the agent starts working on receipt.

**Stays: the exit condition.** The event loop still breaks on this TypeScript test:

```typescript
event.type === 'session.status_idle' && event.stop_reason?.type !== 'requires_action'
```

Do not swap it for a check on `span.outcome_evaluation_end` alone. That event also arrives with `needs_revision`, and a loop that exits there abandons a session that is still working.

**Changes: status reporting.** The client now has a verdict to surface. It can log each `span.outcome_evaluation_end` from the stream that it already reads, or retrieve the session and read `outcome_evaluations`. Either route works.

**Stays: file pickup.** Deliverables use the usual session-outputs mechanism. After the session is idle, the client fetches them through the Files API with `scope_id=session.id`, and `files.list` needs the `managed-agents-2026-04-01` header for `scope_id`. The files come from `/mnt/session/outputs/`, a directory that self-hosted sandboxes lack.